Typing a command into Claude Desktop's terminal does not let a Claude Code mod, hook or watch step around `Bash` denies in an organization under HIPAA. The typed line is judged from the `cwd` folder against whichever denies a mod's `Bash` call would face at that start, within a `Bash` rule's usual limits, and allows are ignored, even the sandbox's. Denying all of `Bash` also stops `open_terminal_tab`. The `hipaa-default` mod applies this reading to calls of `run_in_terminal` on Claude Desktop's own `terminal` server.